Part of a requested design space may never have been explored, and a set of variants may have been generated without the engineer confirming it first. A design-space-explore manifest shows the first condition through a non-empty `requested_not_driving` field and the second through `variant_count_confirmed: false`. Both are raised ahead of any scoring, in Step 1 of the trade-study-report skill in the Claude for Manufacturing plugin.